# The Anthropic Economic Index and Its Plugin

The Anthropic Economic Index is a public dataset that tracks how Claude is used across countries, occupations, and tasks. Its figures are measured from Claude conversations, so the subject of the dataset is use of Claude itself, viewed by place, by occupation, and by task.

One way to reach the dataset is the Anthropic Economic Index plugin, which is listed in the Claude marketplace on claude.com under the tagline "Explore public data on how the world uses Claude." A person adds the plugin to Claude and can then query the Index. The plugin is read-only, meaning that it retrieves data and does not write to the dataset.

## What the plugin provides

Four kinds of information are available through it:

1. Worldwide usage patterns.
2. Profiles of countries and of subregions.
3. Breakdowns by occupation and by task.
4. Side-by-side comparisons of regions.

## The nine tools

The plugin delivers this information through nine tools, and every name begins with the prefix `econ_index_`:

- `econ_index_get_dataset_overview`
- `econ_index_get_global_usage`
- `econ_index_list_countries`
- `econ_index_get_usage_by_country`
- `econ_index_list_subregions`
- `econ_index_get_usage_by_subregion`
- `econ_index_get_occupation_usage`
- `econ_index_list_top_work_tasks`
- `econ_index_compare_regions`

After the prefix, each name continues with a verb. Five tools use `get`, three use `list`, and one uses `compare`, a set of verbs consistent with a plugin that only reads data.